Once `budget_tokens` is gone from a Claude API request, something else has to steer how deeply the model thinks. Under adaptive thinking (Claude 4.6 and later, Claude Mythos Preview), that control is the effort level. The former budget should not be converted into a level; Anthropic's recommended effort levels are the starting point, and your own evaluations decide between them. The setting is `output_config.effort`, named `outputConfig.effort` in Java and PHP and `OutputConfig.Effort` in C# and Go.